**Worked example: sorting feature requests in a HIPAA-ready Claude Enterprise organization**

An administrator's organization has accepted Anthropic's Business Associate Agreement (BAA). Its Primary Owner has also applied the HIPAA configuration, the additional step for Claude Code (local mode) and Cowork (local mode). Five members ask whether the BAA covers what they want to use.

**Request 1: Cowork in Claude Desktop.** The administrator marks it eligible, because the HIPAA configuration is applied. Without the configuration, Cowork in Claude Desktop would not be covered.

**Request 2: the same work in Cowork in the cloud.** This one is marked not covered. Cowork in the cloud is excluded from the BAA.

**Request 3: organizing work in a project.** The answer depends on location. A project in chat is eligible, while a project in another product is not covered even if the member can open it.

**Request 4: a presentation in Claude Slides.** Claude Slides is a beta feature that the BAA does not cover. Switching to Claude Design or Claude Docs changes nothing, since those two betas are also not covered.

**Request 5: a connector, plus a skill.** Third-party data flows through MCPs/Connectors are not covered by Anthropic's BAA, and the same holds for Enterprise Search ("Ask Your Org") and Claude in Chrome. Skills are available but not covered.

The final tally is one eligible request, one that is eligible only in chat, and three that the BAA does not cover.